**Three ways to search OpenAlex through Claude, compared**

The Claude marketplace listing for OpenAlex, an open index of scholarly research, says that its connector lets Claude search the literature as a librarian would. Requests can be as direct as recent open-access reviews, a lab's complete published output, or the papers on a topic that have been cited most since a chosen year. The listing describes three approaches to searching.

| Approach | Starting point | What happens |
|---|---|---|
| Keyword search | Keywords, with Boolean operators | The index is searched by those keywords |
| Semantic search | A sentence describing what you want | Papers that match the meaning are found |
| Systematic search | A query that Claude writes in OQL | Claude previews, tightens and hands over the query |

Keyword and semantic search differ in what the search is based on. The first works from terms and the operators that combine them, and the second works from the meaning of a description.

Systematic search adds a process and a deliverable. OQL is OpenAlex's query language. Claude drafts the query in it, previews the number of results and a sample, and then tightens the query. At the end the user receives the exact query, which can be used to reproduce the search or be cited.

Citation tracing starts from a paper. Given one, the connector can show who cites it and what it builds on.